**Q: Our dashboard logs `usage.speed` from streamed Claude API responses. When a fallback model takes over partway through, can I trust that number for the second model?**

A: No. `usage.speed` is the field to read for the speed a request ran at, but streaming limits what it can tell you. In a stream, `usage.speed` keeps the value from the first event. It isn't updated when a fallback model takes over later, and no other field shows that later model's speed.

Suppose a stream starts in fast mode and then passes to a fallback model after a refusal. The logged value still reflects the first event, whichever speed the fallback ran at. Label the dashboard column for streams as the starting speed rather than the fallback model's speed.